**Q: My understanding is that with claude-code-security-review, PR comments and result uploads stay off until I turn them on. Correct? And can I keep certain folders out of the scan?**

It's the reverse: both are on by default. In the claude-code-security-review GitHub Action, `comment-pr` controls whether the action comments on pull requests with its findings, and `upload-results` controls whether results are uploaded as artifacts. Each is optional and defaults to `true`, so you set one to `false` to switch it off.

To skip folders, use the optional `exclude-directories` input. It takes a comma-separated list of directories to exclude from scanning, and it has no default, so you have to list the directories yourself if you want them left out.